`new CacheControlEphemeral()` is the value that the Claude C# SDK assigns to a block's `CacheControl` property to request prompt caching. The object fills in `Type = "ephemeral"` by itself, so that field needs no assignment. To apply it to a system prompt, supply `System` as a `List<TextBlockParam>` and put the marker on the text block.

```csharp
System = new List<TextBlockParam> {
    new() {
        Text = longSystemPrompt,
        CacheControl = new CacheControlEphemeral(),
    },
},
```